A ticketing company pinned its Anthropic SDK version long ago. A developer now wants the venue assistant to tell organizers that a seating-map recalculation is underway and to keep answering questions. Her editor offers no completion for two shapes she needs, and she considers silencing the checks:

```json
{ "type": "tool_result", "tool_use_id": "toolu_01", "content": "Recalculation started.", "status": "running" }
```

```json
{ "type": "wait_20261101", "name": "wait" }
```

Both belong to async tools on the Messages API, available on Claude Opus 4.8 and newer models. The first is a running result, which leaves a custom tool call open. The second declares the wait tool, which Claude calls when it has nothing to do or say until a result arrives.

The latest SDK version has the types for `status` and the wait tool, so the assistant should move to it. A coding agent that finds the types missing should ask the user before upgrading the SDK.